To predict the next regular charge for a Claude Team plan, count the seats that will be on the plan when the new billing cycle starts, because the amount is based on that number. The charge goes to the payment method on file and arrives up front, at the beginning of the billing cycle. Members added or seats upgraded partway through a cycle are handled separately, with an immediate prorated charge.